Bi-directional communication in MCP Apps lets the user interface, which runs in an iframe, and the host exchange messages in both directions. As designed in SEP-1865 (created 2025-11-21), this exchange uses the standard JSON-RPC base protocol of the Model Context Protocol. SEP-1865 is a historical record of the accepted design, so current requirements come from the MCP specification and its changelog.